A support engineer keeps getting reports that a meeting kiosk app crashes in a hotel lobby, and he has nothing to inspect afterwards. The app is built on the Zoom Meeting SDK for Windows.

Logging and crash dumps are configured in the SDK's `InitParam` structure. The Zoom plugin's Windows reference, in Anthropic's knowledge-work-plugins repository, shows four relevant fields:

```cpp
bool enableGenerateDump;            // Enable crash dump
bool enableLogByDefault;            // Enable logging
unsigned int uiLogFileSize;         // Log file size (MB, default: 5)
const wchar_t* strLogFileFolder;    // Custom log folder path
```

Setting `enableGenerateDump` to true enables crash dumps, and setting `enableLogByDefault` to true enables logging. The log file size is measured in MB and defaults to 5, so `uiLogFileSize` is the field to change if he wants another size. To choose where logs are written, he puts a folder path in `strLogFileFolder` as a wide-character string.